**Glossary: terms for following workflow runs in Claude Managed Agents (beta)**

**Workflow run.** A job that an agent with dynamic workflows starts in its session. It suits work with many pieces, and the server creates threads for it as needed.

**Ending notice.** The message that the server gives the agent after `workflow_run.status_ended`. No stream carries it as an event, so a client can't wait for it directly.

**Notice turn.** An informal name for the agent's turn on an ending notice. It follows each run's end unless the session was archived or terminated. Its events do appear on the stream. The agent is free to launch a further run during this turn, so the client looks for open runs again before concluding anything.

**Budget pause.** The state of a session that went idle with `budget_reached`. If a run ends during this pause, the notice turn is postponed until the client raises the budget or removes it.

**Outcome evaluation.** In a session with an outcome defined (the client's event for this is `user.define_outcome`), no evaluation begins while a run is running. The notice turn can set one off.

**Paused call.** A tool call waiting for the client's confirmation, shown by an `evaluated_permission` of `ask`. Calls pause in two situations: under `always_ask`, and under `auto` when there is no determination. A loop whose only tool branch answers custom tool calls marked `allow` never responds to a paused call, and the call then waits with no time limit.